When the prompt cache misses, the reason may be changed tool definitions, a changed system prompt, or idle time beyond the cache's TTL (time to live). Claude Code 2.1.260 started showing a likely cause of this kind in two places: the `/cost` command and the `prompt_cache` field of the status line. One source of invalidation was also removed for Claude Fable 5.1. On that model, switching the effort level partway through a session with `/effort` stopped invalidating the cache.